**Q: Am I right that I have to look up scopes for each Zoom Docs call individually, and can't assume one scope name covers everything?**

That is correct. In the Zoom Docs API, scope names are defined per operation, and they are frequently granular. The Zoom Docs reference file (`zoom-docs.md`) in the Zoom plugin, part of Anthropic's knowledge-work-plugins repository, lists methods, paths, summaries and operation IDs, but its tables carry no scope names. It tells developers to check the operation's page on the Zoom API Hub for the exact scopes before implementing. An app that calls both `CreateDoc` and `AddCollaborators`, for instance, should have each of those two operation pages checked.